**"Promptable" in one paragraph, please. What makes a Claude offering qualify?**

Two conditions have to hold at the same time. Your end customers (the customers of your own product) can give Claude open-ended instructions, and they can get open-ended output back. With both in place, the offering is promptable. If your product reliably limits either side, or both, the offering is non-promptable. The limit has to be one that the product enforces, because an unenforced limit doesn't count.

The label matters when you offer end customers Enterprise Frontier Safeguards (EFS) or, on certain models, zero data retention (ZDR), since it determines which end customers the offering can serve.